**When I'm deciding which parameters to fix, what should I be reading papers for? The Bio-Research plugin's problem-selection workflow has literature checkpoints, but I don't know what this one covers.**

The one you want is Literature Integration Point 4 in the Meta-Framework of the Bio-Research plugin's scientific-problem-selection skill. It sits inside the Parameter Strategy phase (Skill 4), where you decide which project parameters are fixed and which float. It poses three questions: "How did successful projects handle parameters?", "What parameter choices led to breakthroughs?" and "What over-constraints caused failures?" The reading therefore covers successes and breakthroughs as well as projects that failed because they were over-constrained.